**`${CLAUDE_PLUGIN_ROOT}`: what it is for**

`${CLAUDE_PLUGIN_ROOT}` is the environment variable that Anthropic's plugin-structure skill tells Claude Code plugin authors to use for all path references within a plugin. That covers hook command paths, MCP server command arguments, script execution references and resource file paths.

```json
{
  "command": "bash ${CLAUDE_PLUGIN_ROOT}/scripts/run.sh"
}
```

The reason is that plugins install in different locations, depending on the installation method (marketplace, local, npm), operating system conventions and user preferences.